The team behind a recipe app has a meal-planning lead agent with a nutrition helper and a shopping-list helper. The setup saved cleanly and ran for weeks. Then a developer began swapping the lead's model settings when starting a session, and the call came back with a 400.

One thing to inspect is the inference geography pin, `model.inference_geo`. Claude Managed Agents (beta) requires the coordinator and every agent on its roster, the list of agents it delegates to, to share one pin value or all leave it unset. A mismatched roster is a 400 validation error, and the check runs at two moments: when the agent is saved, and when a `model` override at session creation changes any of the pins. A roster that passed at save time can therefore fail later. The fix is an override that leaves the pins matching across the whole roster.